**A chat product and a workflow run on the same model**

When a production chat application and the threads of a workflow run call the same model, they compete for one allowance. A run in Claude Managed Agents (beta), the execution of a program that coordinates many agents, adds its threads' model requests to the organization's other traffic. The options are to keep headroom for the run or to request an increase. The allowance in question is the Messages API rate limits, applied for whichever model each thread uses.